# Names in a Claude Code marketplace plugin

A plugin distributed through a Claude Code marketplace is referred to in several forms, and each form belongs to a particular command. A marketplace is a catalog whose `.claude-plugin/marketplace.json` file lists plugins as entries. The running example is a marketplace named `my-marketplace`, with an entry named `my-first-plugin` for a plugin that contains one skill, `hello`.

## The install id

Installing uses an identifier made of three pieces: the plugin entry's `name`, the `@` character, and the marketplace's `name`.

```bash
claude plugin install my-first-plugin@my-marketplace
```

Run in a terminal, this reports `✔ Installed plugin: my-first-plugin@my-marketplace (scope: user)`.

## Names in inspection output

The combined form appears again when you list installed plugins. `claude plugin list` shows `my-first-plugin@my-marketplace` together with `Status: ✔ enabled`.

To look inside the plugin, pass its name to the details command:

```bash
claude plugin details my-first-plugin
```

The output includes a `Component inventory` section describing what the plugin loaded. For this plugin the line is `Skills (1)  hello`.

## The skill command

Inside a Claude Code session, a plugin's skill is not run by its bare name. The name of every plugin skill carries the plugin's name as a prefix, so you enter `/my-first-plugin:hello`, and the example skill has Claude greet you.

## Summary of forms

| Purpose | Where it is typed | Form |
|---|---|---|
| Install the plugin | Shell | `my-first-plugin@my-marketplace` |
| Show what loaded | Shell | `my-first-plugin` |
| Run the skill | Session | `/my-first-plugin:hello` |

The `@` connects a plugin to its marketplace, while the colon connects a skill to its plugin.